**Four kinds of investing problem that Invesco names**

Portfolio decisions can be better informed, changing markets can be navigated in clearer ways, client conversations and relationships can be made stronger, and the challenges of building a successful practice can be met with practical thinking. Invesco offers these four as examples of the problem solving it does, writing: "We exist to help you and your clients succeed by solving investing problems". The statement addresses advisors and appears on the Claude marketplace page for the plugin Invesco for Advisors.